Reviewing outbound traffic, a security analyst notices that the company's agent host contacted an internal address moments after someone connected a third-party tool server. No tool had been called yet.

A likely suspect is schema handling. Model Context Protocol (MCP) proposal SEP-2106 (Final, created 2026-01-06) warns that JSON Schema 2020-12 lets `$ref`, the keyword that refers to another schema, point at an absolute URI and not just a place in the same document. A naive implementation that resolves every `$ref` with an HTTP request hands attackers server-side request forgery (SSRF) and fetch amplification. A malicious tool definition can make the host fetch arbitrary URLs, including internal metadata endpoints or large payloads designed to exhaust resources.

The analyst should inspect the tool definitions for such references and confirm the host's behavior: implementations MUST NOT automatically dereference `$ref` values that resolve to a network URI.